# Design note: which SSH client Claude Desktop uses on Windows

On Windows, Claude Desktop can open an SSH session with either of two clients: Microsoft's OpenSSH client or a client built into Desktop. The choice affects how much of your SSH setup applies.

**What the built-in client leaves out.** It disregards some settings in the SSH config, and `CertificateFile` is one example. A connection that works with `ssh` in a terminal can therefore fail in Desktop.

**What Microsoft's client requires.** The first condition concerns how Desktop was installed. If your copy came from the Microsoft Store, install Desktop with the download buttons on the Desktop page so that it can use Microsoft's OpenSSH client. The second condition is the client's version. Running `ssh -V` in PowerShell has to print `OpenSSH_for_Windows_` along with 9.4 or a later version number.

**Where this fits among terminal-only successes.** The Windows case, which covers `ProxyJump`, SSH certificates, and Kerberos, is one of five setups that can work with terminal `ssh` and still fail or behave differently in Desktop. The other four are:

* on macOS or Linux, a `ProxyCommand` that depends on shell variables or AWS credentials
* a `RemoteCommand` used to enter a container
* port forwarding
* a remote Mac that connects to other devices on its local network

For a connection that involves none of the five, Desktop's logs are the next thing to get for troubleshooting.